**Only my tunnel ID was wrong and the domain is fine. Surely I can leave the stored domain alone?**

Not when the setup component issues your server certificate. For a Claude Enterprise MCP tunnel with a setup-issued certificate, you remove the stored domain and run setup again even if the ID is the only wrong value. The exception is Docker Compose when only an added host is wrong, which you fix on that host.

This run needs no valid setup token unless you got one for the correct tunnel. Should setup fail, correct the setup error and repeat the command, or repeat the sync if you use Argo CD. For a research preview tunnel in claude.ai, the procedure applies only on release 3.0.0 or later.